**Reading and tuning the reasoning behind Claude Code's answers**

Tricky debugging and architecture calls justify waiting a little longer for deeper reasoning. In Claude Code, the `/effort` command raises or lowers that depth. The reasoning does not show up in the normal view, so anyone who wants to read it presses Ctrl+O to reach the verbose transcript. Nothing needs to be switched on first, because the feature involved, extended thinking, is enabled by default.